**`networkPolicy.ingress.enabled` is on from the start**

`networkPolicy.ingress.enabled` defaults to `true` in Anthropic's Helm chart for Claude Platform MCP tunnels (research preview), which denies ingress to the proxy pod. Outbound restriction is an additional step:

```yaml
networkPolicy:
  egress:
    enabled: true
```

With it, populate `networkPolicy.egress.mcpServers` with pod label selectors or CIDR ranges that cover the upstream MCP servers. The path from the cloudflared container to the tunnel edge has its own setting, `networkPolicy.egress.cloudflaredEgressCIDRs`.